**Surely removing web search is harmless?**

*My thinking: adding web search changes the request, fine, cache miss. But dropping it once research is done only takes something away, so the Claude API prompt cache should hold. Am I wrong?*

You are, because the rule is symmetric. Disabling web search invalidates the system and messages caches, exactly the two levels that enabling it invalidates. The request that drops the tool can't reuse its cached system prompt or conversation history.

There's a second risk on models with preserved thinking. Editing the tools, the system prompt or an earlier message also invalidates the thinking blocks after the edit, and a request that sends those blocks back can get a 400 error. Adding the web search tool is one such edit. To avoid the error, change tools by appending a message.